A recruiter's assistant agent connects to an outside scheduling service, and a teammate proposes giving that connection the same server-judged setting as the file tools, purely for consistency. Consistency is a weak reason here. In Claude Managed Agents, the connection is an `mcp_toolset`, which grants access to a connected MCP server's capabilities. Its default permission policy, `always_ask`, pauses the session until the client sends a `user.tool_confirmation` event. The `auto` policy, where the server evaluates each call and runs, denies or pauses it, is accepted on an `mcp_toolset` too, but there it lets calls to a third-party service run with no one reviewing them. The advice is to keep `always_ask` on the MCP toolset unless the user asks for fewer approvals. The recommendation to use `auto` applies to the agent toolset, `agent_toolset_20260401`.